**I consented the write permission in Entra. Why are the write tools still missing?**

*My understanding was that once the permission has consent on the app registration, the local Microsoft 365 connector in Claude Desktop on 3P picks it up automatically. Reading works, but the tools that make changes aren't there.*

Consent on the app registration is only half of the setup. Write tools are missing or fail when the matching write scope isn't listed in the `scope` field of the connector's managed configuration entry. Add the write scope to that field, and make sure the same scope is consented on the Microsoft Entra app registration for local mode. Both are required. Enter the name carefully, because Claude Desktop rejects an entry whose `scope` field contains an unrecognized scope name, and the connector then drops out of settings.